A vending-machine operator has 996 site networks cleared to use Claude and wants to add 20 replacements while the old ones stay live. The update bounces.

An IP allowlist holds at most 1,000 ranges. A write through the beta Admin API (header `admin-ip-allowlist-2026-10-22`) that would grow it past that size returns 400 `ip_allowlist_too_many_ranges` and saves nothing. A full list has no room for old and new ranges together, so space must be freed first, in either of two ways:

- Remove ranges that nothing uses.
- Combine several ranges into one broader range. For example, `203.0.113.0/25` and `203.0.113.128/25` fit in the single entry `203.0.113.0/24`.

A combined range is a newly added one, so it can be no broader than `/8` for IPv4 or `/32` for IPv6. Once 16 slots are free, the 20 replacements fit beside the old entries.